# Two paths for a search call: `allowed_callers` explained

Claude's web search tool can be invoked in two ways, and a single field on the tool, `allowed_callers`, selects between them.

On the first path the search is called from inside code execution. Claude writes a piece of code, the code filters what the search returns, and only the relevant remainder reaches the context window. This is called dynamic filtering. It is the default for `web_search_20260209` and later versions, where `allowed_callers` starts as `["code_execution_20260120"]`. A developer might expect an extra bill for running that code, but code execution calls made for filtering add nothing beyond the standard token costs.

On the second path Claude calls web search directly and no filtering happens. A newer version of the tool takes this path when the field is set explicitly:

```json
{
  "type": "web_search_20260318",
  "name": "web_search",
  "allowed_callers": ["direct"]
}
```

The choice has a data retention side. As a feature, web search is eligible for Zero Data Retention (ZDR), subject to restrictions on Covered Models. The versions from `web_search_20260209` onward are the exception: in their default configuration they are not eligible for Legacy ZDR, EFS ZDR or HIPAA readiness, and dynamic filtering is the cause. The `["direct"]` value shown above switches that filtering off.

Model capability can also force the choice. A model that lacks programmatic tool calling must use `["direct"]` with these versions. Otherwise the request is rejected with a 400 error instructing the caller to set the field.